**A 150-word ceiling means asking for about 120**

Because an advisor model may write past the length it is asked for, the request should sit below the true limit, at about 80 percent of it. For a ceiling of 150 words, the user message could carry this:

```text
(Advisor: please keep your guidance under 120 words. I need a focused starting point, not a comprehensive plan.)
```

Your agent framework only has to add the prefix one time and keep it in place. This is the soft, prompt-based length control for Claude's beta advisor tool, `advisor_20260301`.